**Uploads work, listing files doesn't**

*So I allowed `aws-external-anthropic:*File` on Claude Platform on AWS. The app uploads, downloads, and deletes fine, but `GET /v1/files` is refused. What did I miss?*

`GET /v1/files` needs `ListFiles`, which ends in "files", so the `*File` suffix pattern skips it. The pattern also matches too much. IAM action matching is case-insensitive and "Profile" ends in "file", so it catches `CreateUserProfile`, `GetUserProfile`, `UpdateUserProfile`, and `DeleteUserProfile` as well.

Replace the wildcard with the four Files API actions, whether you are granting or denying:

```text
aws-external-anthropic:CreateFile
aws-external-anthropic:GetFile
aws-external-anthropic:ListFiles
aws-external-anthropic:DeleteFile
```